**If I poll activities at 400 a minute, how much room is left for pulling chats and sessions?**

*Claude Enterprise, one parent organization.*

You have 200 requests per minute left. All `/v1/compliance/*` endpoints in Claude's Compliance API draw on one limit of 600 requests per minute for each parent organization, so activity polling, chat retrieval, and session pulls spend the same budget. For a standalone Claude Console organization, one with no parent, the 600 applies to each organization.

Session pulls differ by kind. Local session endpoints count only against the shared 600. Remote session endpoints carry a second request budget on top of it, so staying under 600 satisfies only one of their two limits. Have your client handle 429 Too Many Requests responses.